**Avoiding a prompt caused by an apostrophe in PowerShell**

An apostrophe in text such as `"It's done"` gives a PowerShell argument one meaning when read as quoted and another when read as unquoted, and Claude Code has no static way to validate it. So in `acceptEdits` mode with the PowerShell tool enabled, `Set-Content .\notes.txt "It's done"` asks for permission, even though the path is inside the working directory. The trigger is a quote character in a positional argument. To prevent the prompt, supply the content with a named parameter, for example `-Value`.